**Will deleting a session wipe the vault and memory store it used?**

*Nervous newcomer here. I want to delete a test session in Claude Managed Agents, but I'm afraid it will take my vault and memory store down with it.*

They are safe. Deleting a session in Claude Managed Agents (beta) leaves three kinds of resources in place: files you uploaded, memory stores, and vaults. What the deletion removes is the session's history and the files the session itself produced.

The same rule means cleanup takes extra steps when you do want everything gone. Removing the session is not enough; each uploaded file, memory store, and vault has to be deleted separately.